Ngozi is writing the internal FAQ for a charity that has just rolled out Claude in Excel and Word. For the question "How long does Anthropic keep what we type?", she was about to copy the custom retention period that the organization set for Claude.

That answer would be wrong. The Claude for Microsoft 365 add-ins (Excel, PowerPoint, Word, and Outlook) do not inherit custom data retention settings that an organization may have set. Their inputs and outputs are deleted from Anthropic's backend within 30 days of receipt or generation, except in the cases outlined in Anthropic's privacy article "How long do you store my organization's data?" at https://privacy.claude.com/en/articles/7996866-how-long-do-you-store-my-organization-s-data. Ngozi's FAQ entry should give the 30-day window, note that exceptions exist, link to that article, and state that the custom setting doesn't apply to the add-ins.